**Q: Our team keeps arguing over whether a StoreConnect storefront feature needs custom code on the Salesforce side. Does the StoreConnect Agent Skills plugin for Claude have anything on that?**

It does. The relevant skill in the StoreConnect Agent Skills plugin is `storeconnect-apex-integration`. It deals with customer-owned Apex, along with other Salesforce-side patterns around a StoreConnect storefront. One of its named topics is the question your team is debating, which is deciding whether a requirement needs Apex. Another is using supported records and automation. The skill concerns the Salesforce side of a storefront, while Liquid template logic belongs to a separate skill in the same plugin, `storeconnect-liquid`.